The international-expansion skill in the employment-legal plugin of Anthropic's claude-for-legal repository lists two limits concerning local law. It says it does not advise on specific local employment law, which it calls "outside counsel's job", and it does not state country-specific rules from its own knowledge. Instead, every country is routed through an outside-counsel briefing, and every substantive local-law answer comes from that briefing request.